From a shell, checking a stored checkpoint of tree size 1180 against your organization's current Access Transparency log (a beta feature) needs two headers and one parameter. The headers are `x-api-key`, holding your Compliance API key, and `anthropic-version: 2026-10-21`. The parameter is `from`, set to the stored checkpoint's tree size. All three go to the transparency log's `consistency` endpoint:

```bash
curl --fail-with-body -sS -G "https://api.anthropic.com/v1/compliance/transparency_log/consistency" --data-urlencode "from=1180" -H "x-api-key: $ANTHROPIC_COMPLIANCE_ACCESS_KEY" -H "anthropic-version: 2026-10-21"
```

Replace 1180 with the tree size of the checkpoint you actually hold.